A homework-help site shows Claude's explanation word by word as it is produced. Its developer logs only the total duration of each request, and those numbers don't capture what testers complain about: the blank pause between pressing send and seeing anything at all.

That pause has its own metric, time to first token, abbreviated TTFT. The clock starts when the prompt is sent and stops when the model generates the first token of its response.

TTFT is particularly relevant to this site because it uses streaming on the Claude API, the feature that lets the model begin sending its response before the full output is complete. For an application that streams and aims to feel responsive, the wait for the opening token is the number to watch. The developer can record the moment the prompt goes out and the moment the first token appears, and track that interval separately.